The `id` field of a project in the Claude Compliance API is a string identifier that is opaque. More than one prefix is in use, namely `claude_proj_` and `chan_`. For that reason, identifiers should be compared as whole strings. A project's kind should be read from the boolean `is_coordinated`, which is true when its conversations are remote sessions and false when they are chats, rather than from the prefix.